**Q: While cleaning up our startup code I kept `otel.SetTracerProvider(provider)` and deleted the `SetTextMapPropagator` line below it as redundant. Safe for our Claude tracing?**

Put it back. The two calls do different jobs, and the tracer provider alone is not enough for Claude API spans to join your Go app's trace. `otel.SetTracerProvider(provider)` registers the provider that produces spans. `otel.SetTextMapPropagator(propagation.TraceContext{})` registers the propagator, which OpenTelemetry for Go does not set up by default. Without it, the Anthropic Go SDK sends no `traceparent` header, and API spans have no way to join the trace.

Keep both lines together:

```go
otel.SetTracerProvider(provider)
otel.SetTextMapPropagator(propagation.TraceContext{})

client := anthropic.NewClient()
```

Run them before the first SDK call that should be traced.